Customers of a 3D-printing shop describe a job in chat, and Claude submits it by calling a tool. The shop wants the order details to appear as Claude writes them, and it wants to queue only usable orders.

The Anthropic PHP SDK offers tool input in two forms while streaming. Raw fragments arrive live as `$event->delta->partialJSON` on each `InputJSONDelta`, which suits the preview. The parsed input sits on the final message built by `MessageAccumulator`, which suits execution.

```php
$accumulator = MessageAccumulator::forMessages();
foreach ($stream as $event) {
    $accumulator->accumulate($event);
    if ($event instanceof RawContentBlockDeltaEvent && $event->delta instanceof InputJSONDelta) {
        echo $event->delta->partialJSON;
    }
}
if (!$accumulator->isComplete()) {
    throw new RuntimeException('The stream ended early');
}
$message = $accumulator->message();
```

Tool input that was not valid JSON comes back empty on `$message`, so the shop validates it before running the tool. Streams from `->beta->messages` use the `Beta`-prefixed event and delta classes instead.